# Parked elicitations in mcpdo

A parked elicitation, in the MCP Inspector's mcpdo tool (v2), is a server's request for user input that a non-interactive command left unanswered. The background daemon, `mcpdod`, keeps it in memory with the rest of that connection's state. It remains there until one of two things happens: the elicitation is answered, or it expires after 10 minutes.